Before a Zoom Contact Center channel service on Android is initialized, the app has to gather several values: an `sdkType`, a `serverType`, and one of two alternatives, `entryId` or `apiKey`. Campaign fields join that list when they are needed. According to the Contact Center Android SDK lifecycle guide in the Zoom plugin for Claude, these values go into a single object called `ZoomCCItem`, which the service then receives:

```
service.init(item)
```